The Zoom plugin's general skill runbook, in Anthropic's knowledge-work-plugins repository, gives a lifecycle order of four steps for a Zoom integration:

1. Pick the product path (`REST`, `Meeting SDK`, `Video SDK`, `Apps SDK`, `Phone`, `Contact Center`, etc.).
2. Map the auth flow and required scopes.
3. Define the event model (`webhooks` or `websockets`) and correlation IDs.
4. Validate the deployment model and operational monitoring requirements.

The list sits under the heading "Confirm Lifecycle Order".